Amara bundled a checking script with the Agent Skill that fills order forms for her print shop. When the agent's field mapping is wrong, the script prints "Invalid input" and stops. That message tells the agent neither which field failed nor what to use in its place.

In an Agent Skill, a set of task instructions and supporting files for an agent, validation scripts work well when their errors carry enough information for the agent to self-correct. A useful message looks like this:

```
Field 'signature_date' not found — available fields: customer_name, order_total, signature_date_signed
```

It names the field that was not found and lists the fields that exist, including the close match `signature_date_signed`. Amara rewrites her script's errors in that style, so the agent can revise its mapping and run validation again.